An administrator looking for the control over `/loop` scheduling or over members' extra connectors in Claude Code will not find either in the Claude Code category of the Claude for Government **Config** page. Scheduling follows a switch in Product availability named **Scheduled tasks**, which is on by default. Connectors beyond web search and those the administrator adds follow a choice in Integrations named **Member-added connectors**, which defaults to **None**.